**Getting an overview of tasks (Python Agent SDK)**

For a list of tasks showing each one's ID, title, status, owner and blockers, the Python Agent SDK has a tool that is called with an empty input, `{}`. That tool is `TaskList`. Every entry in its `tasks` output carries `id`, `subject`, `status`, `owner` (which may be None) and `blockedBy`.

```python
# output is the TaskList output dict
for task in output["tasks"]:
    print(task["id"], task["subject"], task["status"], task.get("owner"), task["blockedBy"])
```

Starting with Claude Code v2.1.268, it comes by default on Claude Opus 4.7, Claude Sonnet 4.6, Claude Haiku 4.5 and earlier models only, and other models must opt in.